**`mode: observe`: keep Claude Approvals on without blocking merges**

`mode: observe` is the policy file setting that lets Claude Approvals, the GitHub check that reports who still has to approve, stay on while its check normally stops blocking. First stop requiring the check on branches other than the default branch. Then put the line in every policy file in the repository:

```yaml
# .claude/approvals.yml
version: 1
mode: observe
```

If you have an organization policy, exclude the repository from it by adding `"!org:<repository>/**"` to the `paths` of every organization rule, in the policy's config repository. Classifiers, such as `claude/code_review`, still run and are still billed.